A developer building a grocery price-comparison assistant lets Claude click through supermarket sites. When a click throws an exception, her loop sends back a normal-looking result with the exception text and the current tab list, and she wonders whether Claude can tell that the action failed.

The browser use tool (`browser_toolset_20260801`) on the Claude API has a defined shape for failures. The application code that runs Claude's calls, called the executor, returns an ordinary error `tool_result` with four properties: `is_error` is `true`, text content explains the problem, `toolset_name` is echoed as `"browser"`, and the `browser_state` block, which reports tabs, is left out.

```json
{
  "type": "tool_result",
  "tool_use_id": "toolu_01D7FLrfh4GYq7yT1ULFeyMV",
  "toolset_name": "browser",
  "is_error": true,
  "content": "Error: ref_3 is stale or not found on the current page. Re-read the page to get fresh references."
}
```

Her tab list has to come off the failed result, because the API rejects `browser_state` on an error.